The NPI Registry connector for Claude provides programmatic access to the NPPES NPI Registry API v2.1 from the Centers for Medicare & Medicaid Services (CMS). NPPES stands for National Plan and Provider Enumeration System. The identifier at the center of this API is the National Provider Identifier (NPI), a unique 10-digit identification number that HIPAA requires for covered healthcare providers in the United States.